**Q: I've read a lot of DPA memos that ramble. How does dpa-review lay out each term, and does it say what to do if the other side refuses our changes?**

The dpa-review skill, in the privacy-legal plugin of Anthropic's claude-for-legal repository, has Claude write each core term in a deviation-memo format. That format covers five things: what the counterparty's Data Processing Agreement says, what your playbook says, the gap, the risk, and the proposed redline language. Each term stays a short, self-contained block so a reviewer can skim. For refusals, the memo ends with "If they won't move", which gives each issue's fallback from the config CLAUDE.md, or escalation routing when no fallback exists.